**Q: Once I've added the self-hosted Agent Proxy, what should my Claude Code runners still be allowed to reach on the network? I assumed they need a direct path to Anthropic.**

Limit each runner's egress rule, the rule that sets what the runner can reach on the network, to the proxy. With the self-hosted Agent Proxy (public beta), the runner registers and polls through the proxy by default. Claude Code on the runner also sends the session's requests to the proxy, and that includes Anthropic API calls.

The reason to tighten the rule is that a session can reach whatever its runner's egress rule allows. Any extra destination you leave open there is a destination the session can reach too.